The same line of Ruby appears in two scripts at a kite-surfing school. In one it adds a second beach to the conversation smoothly, and in the other Claude's latest turn drops out of the history.

Both scripts use the Ruby SDK tool runner (beta), and the difference is placement. Inside an `each_message` or `each_streaming` block, `feed_messages` takes over message history, meaning the runner does not append that turn's assistant message or tool results and your code must keep the conversation valid. Reassigning `runner.params[:messages]` inside those blocks takes over too.

Between `next_message` calls, `feed_messages` only injects a follow-up, and the runner keeps managing history:

```ruby
message = runner.next_message
runner.feed_messages({role: "user", content: "Also check Tarifa."})
runner.run_until_finished
```

To add a question without extra bookkeeping, use this stepwise placement. `feed_messages` takes a splat of messages rather than an array.